How much should a teacher tell an AI model before asking for classroom material? The more the teacher shares about who they are, what their students need and how they habitually teach, the better. Supplying this specific context is what makes a request effective. Claude Academy's "AI Fluency for K-12 Educators" course lists the point among its key takeaways on Description, its term for clear, specific prompting that conveys the teacher's vision to the model.